**Q: Two services, identical server-side fallback entries with `speed: null`. One falls back at fast speed, the other at standard. How?**

A: Compare the beta that each service sends to the Claude API, because the two versions read `null` differently.

| Beta | Meaning of `speed: null` on an entry |
| --- | --- |
| `server-side-fallback-2026-07-01` | Standard speed |
| `server-side-fallback-2026-06-01` | Same as leaving `speed` out |

Under the 2026-06-01 beta, the attempt follows the unset rule: on a `speed: "fast"` request, it runs fast where fast mode is available on that model and its limit has room, and standard otherwise. That would explain your fast service. Writing `"standard"` on the entry gives you standard speed without depending on how `null` is read.